# Tracing a single boolean through `process_tool_calls`

One variable, `failed`, carries the halt rule for the browser use tool (`browser_toolset_20260801`). The halt rule says that after one action in a turn fails, the remaining actions are answered but not run. Here is the Python function:

```python
NOT_EXECUTED = "Not executed: an earlier action in this turn failed."


def process_tool_calls(response: Message) -> list[ToolResultBlockParam]:
    tool_results: list[ToolResultBlockParam] = []
    failed = False
    for block in response.content:
        if block.type != "tool_use" or block.toolset_name != "browser":
            continue
        result: ToolResultBlockParam = {
            "type": "tool_result",
            "tool_use_id": block.id,
            "toolset_name": "browser",
        }
        if failed:
            result["content"] = NOT_EXECUTED
            result["is_error"] = True
        else:
            try:
                result["content"] = handle_browser_action(block.name, block.input)
            except Exception as err:
                result["content"] = f"Error: {err}"
                result["is_error"] = True
                failed = True
        tool_results.append(result)
    return tool_results
```

This is the upper half of a two-part design. The lower half, reached through `handle_browser_action`, is a set of member handlers that wrap the browser automation and return result content. The agent sampling loop invokes the function, with the browser toolset in `tools`.

Trace a turn of four calls in which the second throws. For the first, `failed` is `False`, so the handler runs and its output becomes the content. The second also reaches the handler, but the exception produces an error description, `is_error`, and `failed = True`. The third and fourth never touch the browser. Each receives the fixed `NOT_EXECUTED` text with `is_error` set.

The skipping exists because the batch was planned as if every earlier step would succeed, and running the third call would act on a page state that never came about. Notice that `append` sits outside the branches, so all four calls appear in the returned list.